Choosing the right monitoring guide starts with the Claude product in use. For requests traced by the Anthropic SDK or the Claude API, the relevant feature is OpenTelemetry SDK tracing or API tracing. A developer working with the Agent SDK goes to Agent SDK observability, a Claude Code user goes to Claude Code monitoring, and a Cowork user goes to Cowork activity monitoring, all three of which are documented separately.